**I'm writing a validator for our tool configs. What's the full set of keys an advisor entry may contain?**

Allow ten keys in two groups. The advisor tool (beta, Messages API), through which an executor model gets guidance from an advisor model, has six parameters of its own. `type`, `name` and `model` are required, while `max_uses`, `max_tokens` and `caching` are optional.

It also accepts four generic properties that any tool definition can have: `cache_control`, `allowed_callers`, `defer_loading` and `strict`.

Keep `caching` and `cache_control` as separate keys in your schema. The first is the advisor-specific on/off switch for caching the advisor's transcript, and the second is one of the generic tool definition properties.